A contracts manager reads a morning summary that mentions no expiring agreements. He cannot tell whether nothing is expiring or whether the contract system was never searched, and the difference matters to his week.

The `/brief` skill in Anthropic's legal plugin has a general rule for this. If sources are unavailable, it tells Claude to note the gaps prominently so the user knows what was not checked. The rule applies across all three modes, and each template has a place for it. The daily brief (`/brief daily`) ends with "Sources Not Available", for sources that were not connected or returned errors. The topic brief (`/brief topic [query]`) has "Gaps", for missing information or unavailable sources. The incident brief (`/brief incident [topic]`) ends with "Sources Checked". For his daily brief, he checks whether the CLM, the contract system, is listed as unavailable.